While cleaning old entries out of a shell profile, a DevOps engineer finds a variable related to fast mode and wonders whether it still matters. He also has scripts with cleanup handlers, and he needs them to run when a background session is shut down.

Claude Code 2.1.160 answers both questions. It removed `CLAUDE_CODE_OPUS_4_6_FAST_MODE_OVERRIDE`. The environment variable is now a no-op, meaning that setting it has no effect.

The same version improved background-session teardown, which covers `claude rm`, `claude stop` and idle reap. Teardown sends SIGTERM to running shell subprocesses before SIGKILL, so that cleanup handlers run. His scripts receive SIGTERM first when he removes or stops a background session, or when an idle one is reaped.